**Same query, same seven days, yet the page count from the Usage and Cost Analytics API differs from week to week. Why would that vary?**

Pages are measured in rows, and the number of rows follows your data. In the beta Usage and Cost Analytics API, `limit` is the number of rows per page, from 1 to 1,000, with a default of 20. Only combinations that had usage or cost get a row, so a week with more active model-and-workspace combinations fills more pages than a quiet one.

The legacy Usage and Cost API counted time buckets per page with `limit`, which made page counts predictable from the date range. To reduce round trips, set `limit=1000`. The SDK and the `ant` CLI fetch the remaining pages as you read the results, so there `limit` sets only the page size.